A technical writer named Tomás is drafting his first reusable prompt for Claude Code. Out of habit he opens with a friendly sentence telling his teammates what the shortcut will do for them, then wonders whether that is the right voice.

It is not, according to the command-development skill in Anthropic's plugin-dev plugin (repository anthropics/claude-plugins-official). The skill marks this point as important: the examples "are written as instructions FOR Claude (agent consumption), not messages TO users." It adds, "Commands tell Claude what to do, not tell users what will happen."

The reader of a slash command's body is Claude, so the text should be directives. The skill's `/review` example shows the style. It opens with "Review the code in this repository for:" and closes with "Provide specific feedback with file and line references." Tomás rewrites his opening as an imperative addressed to Claude.